**Q: In Claude Code's rewind menu, can I roll back just the files and keep the chat? I also sometimes don't see the code options at all.**

Yes. The menu, opened with `/rewind`, shows the prompts you sent in the session. Pick one, then choose a restore action:

- **Restore code**: reverts file changes and leaves the conversation alone, which is what you want.
- **Restore conversation**: rewinds to that message and keeps your current code.
- **Restore code and conversation**: reverts both.

**Never mind** takes you back to the message list with nothing changed.

The two options that restore code are shown only if the checkpoint (restore point) you selected has tracked file changes to revert. With no such changes, they are absent.